**Claude Code at Syracuse University**

Claude Code was taken up immediately by both developers and non-developers at Syracuse University when it was released there, according to Anthropic's case study. One classroom development specialist who had no Python experience used it to prototype control system software. Andrew Joncas, the university's Assistant Vice President of Enterprise Data and AI, recalled passing a conference room whose monitor read "Claude Code session on writing Extron control system software." In his words, "It had been one week."